The Amazon Bedrock setup for Claude Code GitLab CI/CD (beta) lets GitLab CI jobs assume an IAM role via OIDC, with no static keys. It takes four steps:

1. Enable Amazon Bedrock and request access to the target Claude models.
2. Create an IAM OIDC provider for GitLab, if one is not already present.
3. Create an IAM role trusted by the GitLab OIDC provider, restricted to the project and protected refs.
4. Attach least-privilege permissions for the Amazon Bedrock invoke APIs.